**Anthropic's Terraform provider as a review gate for Claude Tag**

Anthropic's Terraform provider lets changes to Claude Tag, meaning Claude's behavior in Slack, pass through the review you already use for infrastructure. It is the right pick when your other configuration lives in Terraform and you want to read a plan before anything changes in Slack. Teams that operate their own pipeline are better served by calling the Claude Tag API to sync settings from version control. Either way, the API is a beta that only Claude Enterprise organizations can use.